**"Add member" is unavailable although seats appear free (Claude Enterprise)**

Suppose a Claude Enterprise organization shows available seats, yet the "Add member" action can't be used. One way out is buying more seats, which Owners, Primary Owners and members whose custom role has the Billing permission set to "Can manage" are able to do. The other is revoking any invites that the recipients are not going to accept. Both fixes address the same rule: the seat limit includes pending invitations.